A university IT group exposes its course catalog tools to Claude from a campus Kubernetes cluster. A second cluster has just come online, and the developer wants it to serve the same connection, with no separate one to manage.

In Claude Enterprise, this means adding a cluster to the existing MCP tunnel as another install of the tunnel stack. After reading the best practices for several installs, the developer deploys the Helm chart in three steps:

1. Meet the Helm prerequisites, including the new cluster's IP allowlist entry and outbound connections.
2. Choose `gateway.replicaCount` (2 by default) for each cluster so that all installs total at most three tunnel clients, and apply the change in any existing cluster whose count changes.
3. From a new directory, follow the Helm setup from start to end with the chosen count.

The Helm setup marks each step that differs for another install of an existing tunnel.